**If I restore set-aside plugin secrets, only the original plugin sees them, right?**

*Our org replaced a marketplace with a same-named one, and I'm about to run `claude plugin restore-set-aside`.*

No. Restoring lets any plugin installed under that `name@marketplace` id read the options and secrets, including a plugin from the replacement marketplace. If you don't want that, leave them set aside, or delete them with `--discard`:

```bash
claude plugin restore-set-aside formatter@my-marketplace --discard
```

Restoring also doesn't guarantee that your old values return. If the id already holds a value for an option, restoring can keep that current value and drop the set-aside one. The command requires Claude Code v2.1.321 or later.